Business Portfolio, Facebook and Instagram placements, creative QA (quality assurance), Meta Pixel and Conversions API, catalog ads, lead quality, attribution, and experiments are the topics named in one Claude marketplace listing for cross-platform Meta advertising. Twelve AI agent skills address them. Those skills come from Automations.app and make up the plugin Meta Ads Skills - Automations.app.